**Does it matter whether I pick Hosted on Azure or Hosted on Anthropic in Microsoft Foundry? Same Claude models, same features, right?**

The choice matters, and it cuts both ways. Fast mode for Claude Opus 5.5 is hosted on Azure only, and it comes as its own deployment named `claude-opus-5-5-fast`, separate from a regular one.

Per-message `effort` (a beta that sets effort through a system message's `output_config`, enabled by `mid-conversation-output-config-2026-07-01`) leans the other way for some models. With Claude Opus 5.6 and the supported Fable and Mythos models (Claude Fable 5.1, Fable 5.2, Mythos 5.1 and Mythos 5.2), it works only on Hosted on Anthropic deployments. The other models that support it on Foundry, namely Claude Opus 5, Opus 5.5, Sonnet 5.5, Sonnet 5.6 and Haiku 5.5, have no such hosting restriction.